The systems administrator at a university department keeps a wiki page titled "approved AI connectors." It lists which Model Context Protocol (MCP) servers staff may use and who may use each one, but nothing enforces it and it drifts out of date.

With MCP's Enterprise-Managed Authorization extension, that list belongs in the identity provider (IdP), the system staff already sign in through. The enterprise IdP maintains a registry of approved MCP servers together with the access policies for each one. Administrators configure both in their existing identity management tools.

So she would enter the approved servers and each server's policy in the tools she already uses for identity management. The IdP evaluates those policies before issuing tokens, which means the registry determines what a staff member's MCP client can reach, something the wiki page never did.